**My understanding is that a quote from a company we never shortlisted still gets captured by Claude for Manufacturing, just with a warning on it. Correct?**

Correct. Step 11 of the plugin's `supplier-quote-request` skill covers a bid that claims to come from a supplier who is not on the candidate list. Claude is told to ingest it into a supplier bid record like any other response, mark it `not_confirmed_approved`, and flag it. The bid is therefore neither discarded nor treated as coming from an approved source. The mark also matters at the recommendation stage in step 13, where a `not_confirmed_approved` supplier may be recommended only with its requalification named as a condition.